Chatbase deploys AI agents across multiple communication channels so that companies can meet customers where they are. On the business-to-consumer (B2C) side, the Claude-powered support platform covers channels like Instagram, Messenger and WhatsApp. For business-to-business (B2B) customers, it offers an integration with Slack, as Anthropic's case study on the company describes.